**If we encrypt with our own key under EFS, does that let our engineers read what's in the bucket?**

Your team can't read Sealed Safety Data, even though it sits in your own bucket. In Enterprise Frontier Safeguards (EFS), the beta Zero Data Retention offering for Claude's most capable models, Sealed Safety Data consists of prompts, responses, and model reasoning, and it is encrypted in Anthropic's format.

You do have a choice of encryption key. Using your own key is the recommended option, and an Anthropic-managed key is the alternative. Treat that as a decision about which key encrypts the data, and don't plan on your engineers opening the bucket's contents to read conversations.